**How to download the Claude for Microsoft 365 manifest for a Claude for Government agency**

Microsoft 365 Government tenants can't install add-ins from the public add-in store. To give users Claude for Microsoft 365, the Office add-in for Excel, Word, and PowerPoint (early access in Claude for Government), a Microsoft 365 administrator first downloads its manifest, the XML file that tells Office where to load the add-in from.

1. **Settle on one host name.** Ask your Anthropic representative if you don't know your Claude for Government host. If it answers to several names, choose one and use it for every download. The host name in the address determines the add-in's identity, so files fetched under two names install as two separate add-ins.

2. **Build the address.** The path is fixed:

```text
https://<claude-for-government-host>/office/manifest-fedstart.xml
```

3. **Append the parameter for your Microsoft cloud.** A GCC High tenant adds `?officecdn=gcch`, and a DoD tenant adds `?officecdn=dod`. A GCC tenant can add `?officecdn=gcc`. Make this choice before the first deployment. Switching afterward takes three steps: remove the add-in in the admin center, download the file again with the new parameter, and deploy the new file.

4. **Save the file.** Open the address in a browser and save what the host serves.

5. **Inspect it.** Open the saved file and find the `SourceLocation` line. It should name your Claude for Government host. If it names anything else, contact your Anthropic representative.

6. **Deploy it.** Upload the manifest in the Microsoft 365 admin center and assign it to the users who should have the add-in.